# Decision guide: choosing a prompt for counting objects with Claude's vision

Three prompt styles for counting appear in Claude Academy's course on Claude with Google Cloud's Vertex AI, all applied to a photo of 12 marbles. Each travels the same way: a user message with image and text blocks goes to Claude, and a text reply comes back.

**The bare question.** Asking only "How many marbles are in this image?" is the weakest option. It might yield 13 instead of 12, since simple prompts often perform poorly even on clear images. Avoid it when the number has to be right.

**A step-by-step methodology.** Choose this when the target photo is all you have. Tell Claude to identify each unique object one at a time and give it a number, and then to verify the total by a different method, such as starting at the bottom-left corner and counting row by row from left to right. Close by asking for the exact, verified number. In the course's demonstration, this approach reached the correct count of 12.

**A one-shot example.** Choose this when you also have a similar photo whose count you already know. One-shot prompting means showing a single solved case first, and for images it uses multiple image-text pairs in one message:

```
[Image of 11 marbles]
The image above has 11 marbles in it.

[Image of 12 marbles]
How many marbles are in this image?
```

The example significantly improved accuracy on the second photo, and the reply was "I count 12 marbles in this image". Because this request sends multiple images, the course's 2000px maximum for height and width applies, not the 8000px maximum for a single image.